**Glean Assistant and Glean Agents compared**

Glean, a partner product in the Claude Marketplace, has two main products that work with Claude. Glean's listing describes them as follows.

| | Glean Assistant | Glean Agents |
|---|---|---|
| Main job | Helps employees find answers and make informed decisions | Complete multi-step tasks and take action |
| What it draws on | Company knowledge, brought together from connected systems | Company context, paired with Claude's reasoning |
| Where it works | Information from connected systems | Across connected apps |
| Role of Claude | Works with Claude models | Claude's reasoning is combined with the context |

The difference lies in what each one produces. Glean Assistant collects information so that a person can answer a question or reach a decision. Glean Agents go on to carry out work that has several steps, acting in the apps an organization has connected. An organization can either build its own Glean Agents or use existing ones.

Access control is described for Glean as a whole, not for one product alone. The listing says that Glean respects and enforces existing source permissions, meaning the permissions already in place on the systems where information comes from, so that information stays within the access boundaries the organization has set. A further component, Glean Protect, adds sensitive-content detection and AI security controls on top of that permission enforcement.